A newly hired corporate counsel wonders who decided how much to rely on the team's contract extraction software, and whether Claude makes that call on each deal. Claude's ai-tool-handoff skill, in the corporate-legal plugin of Anthropic's claude-for-legal repository, does not decide it. The setting is called the trust level, and it governs how Luminance or Kira output is checked: use as-is, spot-check, or full re-review. It is stored in the practice profile at `~/.claude/plugins/config/claude-for-legal/corporate-legal/CLAUDE.md` and is set at cold-start, based on the team's experience with the tool. Cold-start is the plugin's first-run interview:

```
/corporate-legal:cold-start-interview
```

The skill reads the stored level and applies it when results come back. To see what the team chose, the new counsel opens that file.